An install count of 38,810 appeared on the listing for a debugging plugin in the Claude plugin marketplace on claude.com. That plugin runs in Claude Code and comes with both MCP capabilities and skill capabilities, one of its skills being sentry-code-review. The plugin carrying that figure is the Sentry plugin.